`beta_claude_tag_bundle_target` is the Bundle target object in the Claude Tag API (beta, Claude Enterprise organizations only). Found on `beta/organization/claude_tag/bundles/targets`, it records a single attachment: one Bundle attached to one Slack channel or to one Slack workspace. A Bundle that is attached to three channels therefore has three Bundle targets.